# Runbook: enabling the Safety Cases API on Claude Models on Google Cloud (Anthropic managed)

**Purpose.** Give a service the ability to list, read, and respond to Safety Cases, which Anthropic sends to an organization for investigation and a response.

**Status.** The API is in beta on this platform, as it is on the Claude API and Claude Platform on AWS. It is documented under Enterprise Frontier Safeguards, also a beta, which customers use under their agreement with Anthropic. Examples of that agreement are the Internal use only terms, the Commercial Terms of Service, and the Service Specific Terms.

**Procedure**

1. Confirm that the Compliance API is on, and turn it on if it is off. The Safety Cases API is part of it.
2. Grant the caller the IAM permissions for Safety Cases. The role `roles/claude.admin` includes them. Keep the list of grantees short, because the permissions apply to every workspace.
3. Build the URL from the base URL without the workspace, then add the API's path. For the list of cases, the path is:

   ```
   /v1/compliance/review/cases
   ```

4. Authenticate with Google Cloud credentials.
5. Add the `anthropic-version` header to every request that the service sends.
6. List Safety Cases. A 200 status completes the procedure, whether or not any cases come back.

**If step 6 fails,** recheck the earlier steps in order: the Compliance API setting, the caller's permissions, whether the base URL still includes a workspace, which credentials the service sent, and whether the header is present.